**Q: MCP Inspector in Docker. Where do I get the token?**

There are two ways to get the session token, the value that gates access to a running MCP Inspector. The first is to read it from the container logs after the container starts. The second is to choose the value yourself and pin it with the `MCP_INSPECTOR_API_TOKEN` environment variable:

```bash
docker run --rm -p 127.0.0.1:6274:6274 \
  -e MCP_INSPECTOR_API_TOKEN=<value> \
  ghcr.io/modelcontextprotocol/inspector
```

Replace `<value>` with your token. Pinning helps when a script has to know the token in advance, because it doesn't have to search the logs. In both cases, keep `127.0.0.1:` on the published port, since the Inspector's page discloses the token to whoever can load it.